**Seeing plan limits and session usage during a Cowork task**

Partway through a long Cowork task in Claude Desktop, a user may want to know what the plan's limits are and how much the session has used. The release of 2026-07-21, v1.24012.0, answered that with a card displayed inline in the task, produced without any message going to the model. Two slash commands were added for it: `/cost` and `/usage`.